**Q: Can our org run two top-level @Claude agents, one per department?**

No. In @Claude's configuration model, as described by the `config-guide` skill of the claude-tag-troubleshoot plugin, every organization has exactly one org-level agent. An agent is @Claude's unit of identity, which owns sessions and carries settings such as the model and skills. The org-level agent is what a bare `@Claude` mention resolves to when no narrower agent scope matches. Narrower configuration comes from agent scopes, which are overlays bound to a Slack workspace or to a single channel. If someone tags `@Claude` in a channel that has no channel agent scope, in a workspace that has no workspace agent scope, the single org-level agent supplies the configuration.